A marketing coordinator who has never written a program wants a small tool to assemble weekly campaign numbers. He assumes that only engineers can make such things. Anthropic's 2026 Agentic Coding Trends Report predicts that this assumption will weaken, under the label "Coding capabilities democratize beyond engineering." It names four kinds of non-technical teams: sales, marketing, legal and operations. According to the prediction, these teams gain the ability to automate workflows and build tools with little or no engineering intervention or coding expertise. The coordinator's department is on that list, and his weekly report is the sort of workflow the forecast describes. The prediction belongs to Trend 7 of the report, which concerns agentic coding, the use of AI agents to do coding work, spreading across organizations in 2026.